To survive crashes, the developer of a parcel-locker agent has been sketching a side table that tracks which tool requests are pending, approved or answered. One of the tools prints a shipping label.

The TypeScript reference custom tool loop for Claude Managed Agents (`@anthropic-ai/sdk` 1.19.0 or later, under `client.beta.sessions`) already covers that bookkeeping. It keeps each call's state from the session's own events, so it can reconnect after a dropped stream or pick up after the process restarts.

One hazard remains. A tool that was running when the process died runs again. If the label had been printed but the `user.custom_tool_result` event was never sent, the restarted loop would call the tool a second time. Write every custom tool so that repeating it is safe. Here the label tool could check whether that parcel already has a label before producing another.